**Error as the thread resumes: which idle reason comes next?**

That depends on where the thread stood. This applies to Claude Managed Agents (beta) sessions with async tools, when an `exhausted` error (a `session.error` whose `retry_status` type is `exhausted`) from outside a model request comes as a thread starts to run again.

| Situation at the restart | Idle event has |
| --- | --- |
| Thread at `requires_action`, a call still waits on you | `requires_action` again |
| You answered the last call that waited on you | `retries_exhausted` |
| The server resumed its work on a `running` thread | `retries_exhausted` |

In the first row, scripts stay open. In the other two, scripts are open at the idle event, but the server ends all of them when the thread next runs.